**Q: Right after CI uploaded a new plugin version through the Claude Enterprise Plugins API, members said the plugin was unavailable. Content scanning is enabled. What happened?**

This matches how an unpinned, organization-owned plugin behaves with content scanning on. A version uploaded through the Plugins API is normally served at once. A version served at once can leave members without the plugin during its content scan, and also after a failed scan. Check the new version's `content_scan` to see where it stands.

Publishing follows a different rule. When a member or an administrator publishes a version into the plugin, that version is served and pinned once the publish goes through. On a pinned plugin (`served_version_pinned: true`), later API uploads are stored but not served until someone chooses them.